A custom OpenTelemetry collector is a deployment option for admins of Claude for M365, the set of Claude-powered add-ins for Excel, PowerPoint, Word, and Outlook. Configuring one routes the audit trail to a collector that the admins operate themselves. The option is part of enterprise admin setup and observability, and it comes with configuration keys and a span reference.